**Q: Does the plan that create-cowork-plugin shows list only the parts being built?**

No. In Phase 2 (Component Planning), Anthropic's create-cowork-plugin skill has Claude present a table that also includes the component types it decided not to create. The columns are Component, Count and Purpose. In the skill's example, agents appear with a count of 0:

```
| Component | Count | Purpose |
|---|---|---|
| Skills | 3 | Domain knowledge for X, /do-thing, /check-thing |
| Agents | 0 | Not needed |
| Hooks | 1 | Validate writes |
| MCP | 1 | Connect to service Y |
```

Claude must get the user's confirmation or adjustments before proceeding, and the phase ends with a confirmed list of components to create.